**When Anthropic discloses user information to a government**

Anthropic publishes a policy on how it responds when a government asks for information about its customers or about the end users of its services, and it ties that policy to the values of trust and transparency. The starting rule is restrictive. Anthropic does not disclose such information in response to a government request unless the request is made in accordance with valid legal process. A subpoena or a warrant that has been validly issued is the kind of process the policy gives as an example.

A request does not qualify simply because it arrives looking official. Anthropic evaluates every request to make sure it is legally valid. Scope and clarity matter as well: a request that is overly broad, or one that is vague, may be rejected by Anthropic. The word "may" is accurate here, because the policy reserves the option to reject and does not promise that every such request will be refused.

The requirement of valid legal process has one stated exception. Anthropic will disclose information without that process if it believes there is an emergency that may result in imminent physical harm or death, and that providing the information without delay may avert the emergency. Outside that situation, a government request for data about a customer or an end user is answered with disclosure only when valid legal process, such as a validly issued subpoena or warrant, stands behind it.